**Q: I've built against Zoom's APIs for years, but the MCP tools are new to me. What does the call for a recording's content accept, and which scope does it need?**

That call is `get_recording_resource`, one of four tools on the main Zoom MCP server. In the tool catalog of the Zoom plugin's `zoom-mcp` skill, `meetingId` is its only required parameter. It also accepts `types`, `clip_num`, `play_time`, `raw_passcode` and `encode_passcode`.

The OAuth scope it needs is `cloud_recording:read:content`. Since you come from the REST side, note the skill's warning that Zoom MCP uses its own granular scopes, which are not the same as the older broad REST scopes. Full parameter and output guidance is in the skill's `references/tools.md` file.